It is Mei's first week as a marketing assistant at a travel agency. Her team uses a Claude plugin for search data, and she doesn't yet know how to find the available tasks, pick the right account or handle files in it.

The plugin is Google Search Console by Markifact, from the Claude marketplace, and it includes a component for her situation called `getting-started`. This component teaches how to use the Markifact plugin to discover and run marketing operations, select connections and accounts, and work with files. Those topics match Mei's three gaps: finding and running operations, choosing the connection and account, and working with files. Its listing says to use it "for onboarding or guidance on the plugin's workflow", so it suits a newcomer like Mei and also a colleague who wants guidance on how the workflow goes.